One message to a wedding-registry site asked for a refund on a duplicate gift, reported a broken link and complained about a courier, all in a single paragraph. Tickets of that sort are rare in the developer's ordinary test data, so the overall score of the Claude-based router says little about them.

What the developer needs to track is edge case handling, the criterion that evaluates Claude's performance on unusual or complex tickets.

He creates a dedicated test set of edge cases, for example tangled requests, vague complaints and odd situations that agents remember, and records the correct team for each. He then measures routing accuracy on that set alone. For ticket routing with Claude, the aim is at least 80 percent accuracy on these challenging inputs. With 50 edge cases in the set, that means 40 or more routed correctly.